**Same prompt, two models, different results. Which one is misbehaving?**

*In my A/B test, both arms include "answer directly without deliberating." Claude Fable 5.1 replies straight away, and Claude Fable 5.2 at `medium` effort thinks first.*

Neither is misbehaving. You've reproduced a known difference between the versions. Claude Fable 5.1 usually follows a line like that one. Claude Fable 5.2, in Anthropic's testing, went on thinking despite such a line at `medium` effort and above, and at `high` and above it thinks before almost every reply.

Effort is the parameter that sets thinking depth. If the Claude Fable 5.2 arm is too slow or too costly on easy requests, use a lower effort level for those turns.